**Should I create the Anthropic organization first and subscribe afterward? Trying to plan an afternoon for Claude Models on Google Cloud (Anthropic managed).**

Reverse that: the subscription comes first. The four steps run in this order:

1. Subscribe to the Claude Models on Google Cloud (Anthropic managed) listing in Google Cloud Marketplace.
2. Enable `claude.googleapis.com` and `anthropic-managed-claude.cloudpartnerservices.goog` on the project.
3. Set up the Anthropic organization from the Claude page in the Google Cloud console.
4. Open the Claude Console and copy the workspace ID, which every caller needs.

When you bring a second or third project on board, begin at step 2 and work through step 4 inside that project. If you already have a discount, talk to your Anthropic or Google Cloud account representative before step 1.